The header value `code-execution-2025-05-22` belongs to one version of Claude's code execution tool only: the legacy `code_execution_20250522`, which ran Python and nothing else. It was that version's beta header. The code execution tool lets Claude run code in a sandboxed container through the Messages API, and its current versions, `code_execution_20250825` or later, have no beta header requirement. With a current version, the tool definition is what goes in the request, shown here in Python SDK form:

```python
tools=[{"type": "code_execution_20250825", "name": "code_execution"}]
```